A self-hosted environment changes where a Claude Code session clones from: by default, such sessions clone GitHub Enterprise Server (GHES) repositories from inside the organization's network instead of from Anthropic infrastructure. It does not remove the need for outside reachability. Hosted pre-session flows, such as the repository picker, run on Anthropic's side before a session starts, so the GHES instance must stay reachable from Anthropic infrastructure for self-hosted sessions too. GHES support is available on Team and Enterprise plans.